Read endpoints in Claude Managed Agents (beta) include retrieve, list and stream operations. Their rate limit is 1,200 requests per minute for each organization. Streaming belongs to this group, so a request to stream a session's events is treated as a read operation. The read allowance is four times the 300 requests per minute given to create endpoints, such as those for agents and sessions.